# Incident review: an AWS account that only one admin could see

**Context.** Tomás tried to link the company's AWS account in Anthropic's Verification Portal, where Claude Platform organizations link cloud accounts. His colleague Hana followed along from her own laptop.

**Timeline**

1. Tomás finished the AWS setup, and the portal answered “Couldn’t verify access”. A cloud can need about a minute to apply the setup, so he gave it that minute and clicked **Try again**.
2. The message came back. He checked each likely cause printed under it and reread the setup by clicking **Back to instructions**. None of the causes matched.
3. Tomás opened the account from the **Linked accounts** page and found the status **Verification failed**. Hana saw the account as not linked and doubted that he had started.
4. Tomás put the remaining AWS question to the AWS admins: does a resource control policy stop principals outside the AWS organization from assuming roles? One did.
5. After the admins dealt with the policy, he clicked **Retry verification**, and the status changed to **In progress**.

**Findings**

* Hana's view was accurate. An attempt is stored only in the browser of the person making it until verification succeeds. **Verification failed** and **Waiting for verification** both describe an unlinked account, and the second status calls for **Continue verification**.
* **In progress** already meant success. The link existed, and Anthropic was still sharing the existing user profiles with the account, so the team only had to wait.
* **Taking longer than expected** never appeared. That status also means linked, but with profile sharing stalled. Had it appeared and stayed, the next step was to contact the account team or Anthropic support.